**Which file answers `/deploy` when an old command and a new skill coexist**

Converting a Claude Code custom command can leave two definitions behind if the old file is copied rather than moved:

```
.claude/commands/deploy.md
.claude/skills/deploy/SKILL.md
```

Both map to the name `deploy`, so Claude Code has to pick one for `/deploy`. If edits to `deploy.md` seem to have no effect on that command, the reason is the clash rule: between a file in `.claude/commands/` and a skill of the same name, the skill is the one that runs.